Spotting a payroll problem and correcting it are separate jobs, and the checks in Anthropic's Small Business plugin do only the first. When a punch, an hours total or a pay setting looks wrong, the result is a flag put to the business owner, never an automatic correction. The full list of these checks, with their trigger conditions and suggested wording, belongs to the payroll-prep skill and is kept in a reference file named `anomaly_rules.md` in the anthropics/knowledge-work-plugins repository on GitHub.